# Configuration review: a Claude Desktop draft for the Enterprise Admin Console

An administrator drafted an organization-wide Claude Desktop configuration for the Enterprise Admin Console. The reviewer started from one fact: Anthropic stores the configuration that administrators save, both organization-wide and per group, and delivers it to users' apps.

**Draft item 1: a secret saved as a request header value.**
Change requested. Every request header value that an administrator saves becomes part of the stored configuration, so secrets should be kept out of request headers.

**Draft item 2: the inference provider's API key entered in the console.**
Change requested. Credentials for the inference provider (the service that answers model requests) and for MCP servers, such as API keys, bearer tokens, and secrets, belong on users' devices. Anthropic doesn't store them, and the console refuses to save such a credential when it recognizes one.

**Draft item 3: the client secret of a Google Desktop-app OAuth client.**
Approved. This is the one exception and the only credential that the configuration has a field for, and Google doesn't treat it as confidential. It can be entered for Google sign-in to the provider or for a managed MCP server that signs in with Google.

**Draft item 4: a plugin marketplace location and installation settings.**
Approved. The console stores those values, while plugin and skill content remains in the organization's own repositories or on devices. Content that Claude reads joins the conversation, which goes to the inference provider.

**Reviewer's side note on Claude organization API keys.**
Keys created under **Organization settings > API** are a different kind of credential. Anthropic stores a hash of each one, not the key itself, along with its name and scopes, a hint made of its first and last few characters, and who created, disabled, or deleted it and when.